**The training total went down overnight**

Lucía, a people-analytics specialist, charts how many Claude course records her company has each week. This week's count is lower than last week's, and she suspects a bug in her export.

A drop can be legitimate. Her export calls the List Academy Enrollments endpoint of the Claude API, `GET /v1/organizations/academy/enrollments`, where each Academy Enrollment is one member's progress in one Claude Academy course. An enrollment can disappear from that list with no notice. Two examples are a member leaving the organization and a member deleting their Claude Academy data.

To see which records went, Lucía compares the enrollment `id` values from a full listing with those she saved last week. Her code should not assume that a record seen once will appear again. This endpoint is limited to Claude Enterprise organizations; Claude Platform (Claude Console) organizations and organizations with HIPAA readiness enabled cannot use it.